**Q: Our endpoint security tool flagged Claude Code writing to `/proc/self/mem` on a Linux server used for Claude Desktop SSH remote sessions. What is that, and do sessions break if the tool blocks it?**

That write is known behavior. With Claude Desktop 19.28495.1 or later and Claude Code 2.1.345 or later, on a Linux host or in WSL, Claude Code can write to its own `/proc/self/mem` as it starts. The purpose is to clear the inference credential from its environment.

Some endpoint security tools report the write, which matches the alert you saw. Blocking it doesn't break anything at startup: if a tool refuses the write, the session still starts.